Agent view, the research-preview Claude Code screen opened with `claude agents`, lets you open a stopped background session from its row. Version 2.1.203 changed the case where that session's conversation is already open in another running session. Agent view began refusing the request with a message instead of failing the row.